**Questions and Answers on Zoom MCP in the Zoom Plugin for Claude**

*Where does this guidance come from?*
It comes from "APIs vs MCP Routing", a guide inside the general skill of the partner-built Zoom plugin in Anthropic's knowledge-work-plugins GitHub repository. The guide helps decide whether a request belongs with Zoom APIs, Zoom MCP (Model Context Protocol, the tool interface for AI agents), or the two together.

*Which projects suit the `zoom-mcp` skill?*
The guide's fit checklist lists five: custom tools for AI models, data integration services for AI assistants, specialized assistants that need tool discovery, extensions of AI capabilities with external services via MCP, and enterprise AI solutions that need interoperable agent tooling.

*Does each customer get its own MCP endpoint?*
The guide warns against assuming per-customer dedicated endpoint generation, because the endpoint model is shared by instance or cluster.

*How is Zoom-hosted MCP organized?*
It follows a product-scoped server model. Server surfaces can be scoped to products, for example Meetings, Team Chat or Whiteboard, and the guide says to route by product when such surfaces are available. Access is governed and OAuth-scoped.

*Can a client connect over stdio?*
A local stdio mode may be available, depending on client setup. The remote server, however, is consumed over Streamable HTTP/SSE, and remote Zoom MCP routing assumes that transport.

*Which clients typically work with it?*
According to the guide, typical supported MCP clients include Claude and MCP-capable tooling for VS Code.